**Q: I run IT at a nonprofit and we're weighing staff adoption. How was the Epilepsy Foundation approaching Claude internally?**

David-Alexandre Jost, the Foundation's Chief Technology and Innovations Officer, described the internal rollout to Anthropic as a trial to see how Claude fits for adoption across the organization. He said the IT side already had the governance to support it. His next aim was broader AI fluency. The Foundation was planning to use the courses available for nonprofits and to teach its core and development teams how to build context in Projects, share that context, and work more collaboratively so that people weren't each starting from scratch. Jost's goal was confidence that AI-assisted work is accurate and good enough to share with the community.